**Where to turn on Zoom's recap and transcript features**

Readying a Zoom account for the Zoom MCP (Model Context Protocol) server means switching on two features, Smart Recording and Meeting Summary. The OAuth setup guide of the Zoom plugin, in Anthropic's knowledge-work-plugins repository, places both in the Zoom web portal. Starting from Admin, the user opens Account Management, then Account Settings, and arrives at the section that holds the two settings, AI Companion.